Editing an environment file at a botanical garden, a technician reaches the two image lines for Claude's link to the plant catalog. One points to an image she rebuilt an hour earlier, and she hesitates over whether to overwrite it.

In a Docker Compose install of an MCP tunnel for Claude Enterprise, `PROXY_IMAGE` and `TUNNEL_CLIENT_IMAGE` in `.env` must hold only digests that were verified or self-built. This matters beyond the upgrade itself, because the daily renewal also runs the image in `PROXY_IMAGE`.

She decides for each variable separately. An image just rebuilt on the new release with a forward proxy's CA, and pinned in that rebuild step, is kept. Any other image gets the new release's digest, taken from the MCP tunnel releases page and verified with cosign before the file is changed.